Generic answers are what an AI tends to produce when it lacks context about a scientist's work, according to the Claude Academy beta course AI Fluency for Scientists. The remedy is to supply what the AI needs and keep that information available from one session to the next. A learner who does so ends up with five experiments to try and an AI familiar with their research, methods and goals. The course teaches this under the heading "Give AI the context and goals it needs."